**Defining a handoff before building either side**

Settling the shape of a handoff only after the producing and consuming skills are finished leaves one of the two wrong, according to the Claude for Manufacturing plugin. For that reason the definitions came ahead of the skills deliberately. The plugin reports that its twelve skills are now all built and that every listed handoff has both a producer and a consumer in place. The definitions written in advance are the handoff contracts in `shared/contracts/`.